Revoking a certificate authority (CA) on an MCP tunnel in Claude Enterprise affects the server certificates that you issued from it: they no longer meet the issuer requirement, even if they are still within their validity period. The same is true when the CA has expired or was never added to the tunnel. A server certificate that you issue needs valid dates of its own and a direct signature from a CA that is added and not revoked or expired, which is called an active CA.